# Code review: a request handler that uses Claude Managed Agents

This Python handler targets Claude Managed Agents (beta), where an agent is a persisted, versioned configuration and a session is a run that references it. Unrelated arguments are left out, and uppercase names are the application's own values.

```python
def handle_request():
    agent = client.beta.agents.create(model=MODEL, tools=TOOLS)
    return client.beta.sessions.create(
        agent=agent.id,
        system=SYSTEM_PROMPT,
    )
```

**Finding 1: `system` is on the wrong call.** `model`, `system` and `tools` are fields of `agents.create()`. None of them should be passed at the top level of `sessions.create()`. When a single session needs different values, Managed Agents has a separate mechanism for overriding agent configuration for a session.

**Finding 2: the agent is created on the hot path.** Each invocation leaves another orphaned agent behind, and each one waits on the create call with no benefit.

**Finding 3: the benefits of versioning are lost.** Reusing one agent lets the team adjust the prompt or add a tool without breaking sessions in progress, roll back a change that regresses, and A/B test versions side by side. A fresh `agents.create()` per run makes all three impossible.

**Requested change:** split setup from runtime.

```python
# setup
agent_id = load_agent_id()
if agent_id is None:
    agent = client.beta.agents.create(
        model=MODEL, system=SYSTEM_PROMPT, tools=TOOLS,
    )
    save_agent(agent.id, agent.version)

# runtime
def handle_request():
    return client.beta.sessions.create(agent=load_agent_id())
```

`load_agent_id` and `save_agent` are helpers that the application writes. They can be backed by a config file, an environment variable or a secrets manager. A standalone setup script works in place of the guarded block.